The terminal says the install failed and little else. A developer at a marina is using Helm to deploy the stack that lets a Claude agent reach the berth-reservation server inside the marina's network, and wants to see what went wrong before changing anything.

In MCP tunnels on Claude Platform, a research preview, the Helm chart runs the setup component as a pre-install hook Job. That component authenticates to the Tunnels API by exchanging an OIDC JWT through your federation rule. When it fails, the Job is left in the cluster for inspection, so its output is still available:

```bash
kubectl logs job/mcp-tunnel-setup -n mcp-tunnel
```

Read the logs first and clean up afterward. Helm doesn't manage hook resources, so the Job has to be deleted by hand before the install is tried again.